**Decision guide: why are bootstrap settings missing in Claude Desktop?**

A bootstrap server returns each user's Claude Desktop configuration as JSON. When returned values don't take effect, the scope of the gap points to the cause.

**Is nothing applied, with a dialog on screen?** The **Apply settings from your organization?** dialog means that the entire response is held for user consent. No part of it is active yet. The consent prompt covers items such as sign-in addresses, inference endpoints, helper scripts and connectors. The boolean `trustBootstrapDelivery` (Claude Desktop 1.26832.0 and later) skips it. Left unset, the prompt is skipped only on devices where machine-wide device management set `bootstrapUrl`. On those devices, users see it only when `trustBootstrapDelivery` is `false`.

**Are only some keys missing?** They probably failed schema validation, are structurally excluded, or were removed by origin pinning. The desktop log lists each dropped key with its reason:

| Platform | Log |
| - | - |
| macOS | `~/Library/Logs/Claude-3p/main.log` |
| Windows | `%LOCALAPPDATA%\Claude-3p\logs\main.log` |
| Linux | `~/.config/Claude-3p/logs/main.log` |

**Is a recent server change missing from running apps, with no restart prompt?** An app that is already running re-checks the server in the background and acts on a change only after two consecutive re-checks return matching values. A difference in `expiresAt` alone is treated as no change. Search `main.log` for `served configuration changed again before it was confirmed`. That line indicates a server whose response differs on every request, such as one issuing a fresh credential each time. In that case the running app applies none of the changes until it relaunches.